The Zoom plugin's message card reference includes best practices for button design in Zoom Team Chat chatbot cards. It recommends labels that are clear and action-oriented, and its examples are "Approve Request", "View Details" and "Cancel Order". It advises against vague labels, naming "OK", "Click Here" and "Button" as ones to avoid. A button's label is the `text` property of an item in the `actions` component, as in this item:

```javascript
{ "text": "View Details", "value": "details_500", "style": "Default" }
```